A missing tool call in a request that asks for JSON output and also supplies your own tools can be traced to thinking being off. Claude Haiku 5.5 on the Claude API may leave out a call it actually needs under those conditions. The setting that suits this combination of JSON output and custom tools is adaptive thinking: replace `{"type": "disabled"}` with `{"type": "adaptive"}`, or drop the `thinking` field from the request.